One fix broke two working tools. A developer on a language-school timetable agent added a single new address block to the proxy's allowlist, and the new room-booking server began answering while the older roster and calendar servers on `172.16.x.x` addresses stopped.

The cause is how `upstream.allowed_ips` behaves in MCP tunnels on Claude Platform, which are in research preview. With the setting absent, the proxy dials the RFC1918 private ranges. Setting it replaces that default rather than extending it, so a one-entry list permits only that entry. The private ranges used by the other upstream MCP servers have to be written in:

```yaml
# config/mcp-proxy.yaml
upstream:
  allowed_ips:
    - 198.51.100.0/28   # room-booking server
    - 172.16.0.0/12     # roster and calendar servers
```

The entry for the new server should be the narrowest CIDR block that covers it.